**Decision guide: will Claude Code's diff pane open by itself?**

The built-in `diff` mod can open its pane of uncommitted changes without anyone typing `/diff`. These questions settle whether it does.

1. **What triggered it?** The first attempt comes from the main loop's first successful edit of the session. A subagent's edit or a shell command never makes that first ask.
2. **Is the setting right?** The fullscreen layout must dock the pane beside the transcript, and file checkpointing must be on. Nothing opens where the surface does not report its layout or where the session started in no repository.
3. **What did the person choose before?** With no earlier choice, the terminal needs 144 columns. If they kept the pane open before, 110 columns are enough. If they closed it, they are left alone.
4. **Is it a background session?** Such a session is fullscreen even when the `tui` setting is `default`, and there the pane opens by itself only for a person who kept it open before.
5. **Is there anything to show?** An unrequested open runs its own fetch. The pane appears only if the fetch succeeds, lists a file, and the person has not opened or closed the pane meanwhile. It therefore never lands on `No changes this session` or `Diff unavailable`. After a miss, it asks again when that fetch ends if an edit or shell command landed during it, and otherwise at the next one that lands.
6. **Was the session resumed or continued?** If its transcript already holds such an edit, the same terms apply as soon as the width is known. The built-in panel opens on restored history even when the tree lists nothing, whereas the mod waits for the next edit or shell command that lands.